**Q: Catching up after a break from Claude Code. Is `/fork` gone? And did copying older replies or checking plugins get any easier around then?**

`/fork` still works, but Claude Code 2.1.77 renamed the command to `/branch` and kept `/fork` as an alias. That release also gave `/copy` an optional index: `/copy N` copies the Nth-latest assistant response, so `/copy 2` takes the second most recent one. Plugin authors got a more thorough `claude plugin validate`, which since 2.1.77 checks the frontmatter of skills, agents and commands as well as `hooks/hooks.json`, catching YAML parse errors and schema violations.